A marketing assistant has a poster mockup and a pitch deck from Claude, and her manager wants both as PowerPoint files. With Design and Slides in Claude Desktop on third-party (3P), she opens each one and clicks **Export**, but the formats differ by type.

The deck exports to PowerPoint, PDF, and HTML. In Claude Desktop 6.28899.2 or later, she can also export a single slide as PNG.

The poster is a design, and a design can't be exported to PowerPoint. Designs export to HTML, PDF, and PNG, and **Entire project (.zip)** exports a design's pages, files, and uploads together. She can send her manager the poster as PDF or PNG instead.

Google Slides is not a way around the limit, because users can't send designs or decks to Google Slides.